Dana, a data analyst, switched on a Claude Code extra that shows short "Heads up" notes above her prompt input during long tasks. After a week she finds the notes distracting and wants them gone.

Those notes come from "You should know", a plugin built into Claude Code that is off by default and requires v2.1.287 or later. She can disable it at the Claude Code prompt:

```text
/plugin disable cc-plugin-you-should-know@builtin
```

Running `/plugin` and turning the plugin off from the **Built-in** tab does the same job.

She can also do it straight from a note. If she chooses **Dismiss** without opening **Learn more** first, a `Dismissed.` line appears with a **Turn off suggestions** choice. She has to pick it quickly, because that line clears after 20 seconds.